**Questions and answers: tuning and testing Claude content moderation**

*My moderation system gives only "violation" or "no violation". Can I act more gradually?*

Yes. Binary classification is one option, and another is to have Claude sort messages into several risk levels. Doing so gives you control over how aggressively the application moderates.

*What scale can I use?*

The Python example function `assess_risk_level(message, unsafe_categories)` uses four steps: 0 for no risk, 1 for low risk, 2 for medium risk and 3 for high risk. Here `unsafe_categories` is your list of disallowed content types. The function returns the risk level, the violated categories and an explanation.

*What is the number based on?*

The prompt tells Claude to choose a level according to its confidence that the message should be moderated, judged against the unsafe categories you supplied.

*What would my application do with each level?*

That is your policy to set. One arrangement blocks a query outright when it is rated high risk, and flags a user for human review once that user has sent many medium-risk queries. In this sketch, `block` and `record_medium_risk` are placeholders for your own code:

```python
risk_level, violated_categories, explanation = assess_risk_level(
    comment, unsafe_categories
)

if risk_level == 3:
    block(comment)
elif risk_level == 2:
    record_medium_risk(comment)
```

*How do I find out whether my moderation prompt is accurate?*

Treat it as you would any classifier, because content moderation is a classification task. The Claude Cookbook's classification recipe lays out techniques that carry over to measuring the accuracy of a moderation system built on Claude.